A script that sorts Claude plugins by scan verdict at an airline maintenance company has no bucket for one entry: the verdict is missing, and so is the reason. The developer expects the gap to clear with the next nightly run, but it does not.

In the Plugins API for Claude Enterprise organizations, `content_scan` holds the served version's scan result. When `content_scan.status` is `errored`, the scan has no `assessment`, so a test that looks only for `warn`, `fail` or `unknown` never catches it. A security inventory needs a separate test on `status` and should flag the plugin for review when it reads `errored`.

Expect some of these flags to repeat. A `null` `reason` stays while the compliance configuration that prevented the scan is in place, so the `errored` test flags that plugin on every run for as long as the configuration remains.